**What comes back after a vault credential is deleted**

After `DELETE /v1/vaults/{vault_id}/credentials/{credential_id}` succeeds, the Claude API replies with a short confirmation of the deleted credential. The reply holds a `type` field, a `vault_credential_id` field and an `id` field, the last of which is deprecated. This response of the beta Delete a Credential endpoint is called a `BetaManagedAgentsDeletedCredential` object.